**If the test fails while I'm connecting a Claude Tag gateway, do I end up with a half-registered entry that I have to clean up?**

No. A failed connection check registers nothing, so there is no leftover entry to remove.

The connection check is what the console does when you connect a gateway: it confirms that the gateway performs the subject check, meaning it verifies that each token belongs to your organization. To run it, keep the **Run the check** option selected in the **Connect a gateway** dialog and click **Run check and connect**. Allow it some time, because it can take up to a minute. If you see "The check didn't pass", fix the gateway and connect it again.